Companies spending $10k+/year on Claude Code supply the best practices that form one of four topics in an Anthropic webinar, according to Anthropic's description. A second topic is scaling adoption: how senior engineers move teams from individual contributor workflows to AI supervision. Return on investment (ROI) and workflow transformation is a third, presented through quantified productivity gains and before/after comparisons of development processes. The remaining topic is advanced Claude Code techniques, shown as real implementations of subagents, hooks and multi-agent workflows. These four make up the on-demand webinar "Claude Code Best Practices: Power User Insights from Lightspeed Portfolio Companies."